Anyone reconciling costs after a refusal should treat the first attempt and the retry as separate charges. Whether the refusal is billed is defined in the Refusals and fallback pricing documentation for Claude Platform. Server tool runs that happened ahead of the refusal are not paid back, and neither is a billed refusal. The discount applies only to caching on the retry sent to another model, and it comes from the beta feature named fallback credit.